# Worked example: one `always_ask` tool in five setups

A TypeScript Agent SDK app runs an in-process MCP server named `records` with a `list_records` tool annotated `readOnlyHint: true`. The server's policy list marks that tool `always_ask`. The app meets the list's minimums, Agent SDK v0.3.301 and Claude Code v2.1.301, and loads no plugins.

```typescript
mcpServers: {
  records: {
    ...records,
    tools: [{ name: "list_records", permission_policy: "always_ask" as const }]
  }
},
allowedTools: ["mcp__records__*"]
```

1. **`default` mode with a `canUseTool` callback.** The wildcard covers the tool, but `always_ask` outranks `allowedTools` entries and allow rules. The callback is asked. A `permissionPromptToolName` tool could receive the request instead.
2. **`dontAsk` mode.** The call is denied. Had a plugin been loaded, a mod in it could have approved the call first.
3. **`plan` mode, with auto mode available and plan-mode review on.** The read-only annotation routes the call to the auto mode classifier, which can allow it. An `always_ask` tool without that annotation would reach the callback. Annotating `{ readOnlyHint: true, destructiveHint: true }` brings `list_records` to the callback too.
4. **`bypassPermissions` in a cloud session.** `CLAUDE_CODE_REMOTE` is `true` there, so the call is approved and the callback is skipped regardless of annotations. Where the variable isn't `true`, the callback runs. Choosing `default` or `acceptEdits` mode for the cloud session restores it.
5. **No approver.** The app omits both `canUseTool` and `permissionPromptToolName`, or sets `permissionPrompts` to `'none'`. A call that still needs approval is denied, unless a `PermissionRequest` hook allows it.

The auto mode classifier can also approve such a call when the session runs in `auto` mode.